An inference profile ID is what a request passes to call a Claude model on Amazon Bedrock's `bedrock-runtime` endpoint. It consists of the base model ID with a prefix such as `global.` or `us.` in front:

```text
global.anthropic.claude-opus-5-5
```

Here `global.` is the prefix and `anthropic.claude-opus-5-5` is the base ID. The rule is not limited to dateless IDs: dated IDs of models before the Claude 4.6 generation need an inference profile prefix as well.